**Short sessions do not need summarizing**

An agent whose sessions finish comfortably within the context limit already has room for its entire history. Replacing earlier turns with a summary would strip out specific details in order to free space that the session was never going to use. That trade of fidelity for headroom is what compaction makes on the Claude API. It pays off when a conversation gets long, but a builder whose workload naturally stays under the limit should deliberately leave compaction out of the configuration.